A category manager wants a separate, personalized warning for each of ten at-risk products and says so explicitly. The notify-templates skill in Anthropic's StockPilot workshop covers this case: Claude fills the template once per SKU and writes all the lines to the outbox in one Bash command. The skill's sketch loops over rows from `batch_days_of_cover.py`:

```bash
python -c '
import json
rows = [...top-10 from batch_days_of_cover.py...]
with open("/mnt/user/sinks/outbox.jsonl", "a") as f:
    for r in rows:
        f.write(json.dumps({"channel": "ops", "sku": r["sku"],
                            "message": f":warning: Low stock — {r[\"sku\"]} ..."}) + "\n")
'
```

The `rows` line and the trailing dots are placeholders. The skill says not to call `send_slack_alert`, or any subagent, once per SKU, because "that's N model round-trips for template-filling." This per-SKU route applies when the task explicitly requests it; sweeps and daily checks get one summary notification.